The Task 5 (Report Assembly) workflow of the initiating-coverage skill ends by setting a quality bar for the report that Claude assembles. It describes the report as "the complete professional work product" and tells Claude to deliver institutional-quality research "worthy of a $1M+ investment decision." The skill is part of the equity-research plugin in Anthropic's financial-services GitHub repository. According to that repository's README, its agents draft analyst work for review by a qualified professional, and nothing in it constitutes investment advice.